**Q: A teammate pointed me to the Claude Platform tutorial "Build a tool-using agent". I only care about the loop. Do I have to type in all the earlier parts before it will run?**

No. The tutorial is organized as five concentric "rings", and every ring is a complete program. You can copy any one into a fresh file and run it without code from the earlier rings.

Reading them in order still helps, because each ring adds exactly one concept to the one before it. They all build a calendar-management agent around a `create_calendar_event` tool. Ring 1 makes a single tool call. Ring 2 adds the agentic loop, a `while` loop that keeps running tools and returning their results. By the end you have written that loop by hand and replaced it with the tool runner SDK abstraction.